**Claude Managed Agents and the advisor tool in the Go SDK**

Claude Managed Agents gained support in the Anthropic Go SDK (`anthropic-sdk-go`) with version 1.33.0, which was released on 2026-04-08. The advisor tool followed one day later: version 1.34.0, dated 2026-04-09, added it to the SDK's API surface as a beta feature. The two arrived in consecutive releases, so a Go project pinned to 1.33.0 has Managed Agents support but does not yet have the beta advisor tool.